**Resumable Messages beta plus server tools: same `pause_turn` handling as usual?**

No. `pause_turn` means that the server-side loop running Claude's server tools reached its iteration limit. The usual fix on the Claude Messages API is to add the paused content as an assistant message and resend the request. When the request enables Resumable Messages, which are in beta and let one turn span several requests, you continue the paused response with its resumption token.

Watch for this if you reuse an existing retry loop. A continuation request that has Resumable Messages enabled but carries no token can return a 400 error, so the loop needs to send the token from the paused response.